A city transit help bot resends the same timetable PDF with every rider's question, and the developer wants those repeat queries to perform better. He has heard of a setting for this but cannot tell where in the request it belongs.

Prompt caching on the Claude API improves performance when one PDF is analyzed repeatedly. It is enabled by adding `"cache_control": {"type": "ephemeral"}` to the PDF's `document` content block as a top-level field, a sibling of `type` and `source` rather than a key inside `source`. In Python, with `pdf_data` holding the base64-encoded timetable:

```python
document = {
    "type": "document",
    "source": {
        "type": "base64",
        "media_type": "application/pdf",
        "data": pdf_data,
    },
    "cache_control": {"type": "ephemeral"},
}
```

This block goes first in the user message passed to `client.messages.create`, with the rider's question in a text block after it.